**Personal connectors in Claude Tag**

Personal connectors are the tools a person adds to their own claude.ai account, such as their calendar or their email. In Claude Tag, where Claude takes requests in Slack channels, these connectors become useful when the person asks for something that needs one of those tools. Claude can then offer to use that person's connector for the task. The connector belongs to the individual's account, which sets it apart from the Claude Tag connectors an admin attaches to a channel.